Turning on a link between Claude and an outside tool does not bring it under the Business Associate Agreement (BAA), so protected health information (PHI) must stay out. This applies in Claude Enterprise organizations using the HIPAA configuration for local Claude Code and Cowork sessions. The page **Organization settings > Connectors** is where an Owner enables Google Drive, Gmail, Google Calendar, or a custom connector one at a time, switches on the built-in GitHub integration, and approves individual desktop extensions through the **Desktop extension allowlist**. Claude in Chrome has its own page, **Organization settings > Claude in Chrome**. Every one of these is Not covered.